The Claude Console IP allowlist was a beta control, released on November 5, 2026, that an organization set up to restrict where its requests could come from. Entries could be IPv4 addresses, IPv6 addresses, or CIDR ranges, up to 1,000 per organization. Requests from addresses not on the list were refused, which limited where a leaked API key could be used. The refusal applied to covered services.